**Q: I've been burned by late flights before. Can LetsFG tell me anything about how reliable a particular flight is?**

It can, through a check of the flight's history. LetsFG, a travel booking plugin in the Claude marketplace, says it looks at two measures when you ask Claude for flights. The first is the flight's on-time record, taken over its last 14 departures. The second is how often that flight is cancelled. The history check is one of the five steps LetsFG lists for a flight search, coming after it prices the whole trip and before it presents its final picks to you.